Naming a Claude Code session automatically is possible when the session is new, resumed, or forked from an existing one. Those cases reach a SessionStart hook as an input `source` of `"startup"`, `"resume"`, or `"fork"`, and in them the hook can return `sessionTitle` in `hookSpecificOutput` to set the name, for example `"sessionTitle": "auth-refactor"`. To avoid overwriting an existing custom title, the hook can first check the `session_title` input field. A title from a plugin that finishes installing after the SessionStart hooks have run is ignored.